# Procedure: turn a Claude Science pipeline into a skill for your lab

A skill saves a pipeline so that everyone in a lab can run the same steps on data of their own. When several skills belong together with the connectors they rely on, make a plugin to bundle them. You need a Team or Enterprise plan to share either kind.

1. Return to the Claude Science chat where the analysis ran and ask Claude to package it. For example:

   > Package this RNA-seq pipeline as a .skill file for my lab. Include the scripts, package versions, and quality control thresholds. Leave out data and keys.

2. Claude sends a `.skill` file. Select **Save skill** on it.
3. Start a new chat and try the skill on a dataset that you know well.
4. Go to your skills at claude.ai/customize/skills/yours, open the skill's menu, select **Share**, and add your teammates.

**What teammates get.** After turning the skill on, a teammate can ask Claude to run it. Your updates to the skill reach them too. Running it on their own compute takes one more thing, which is a copy of the skill's scripts on that machine.

**If you made a plugin.** Sharing follows the same pattern, starting from your plugins at claude.ai/customize/plugins/yours. Specialists that you added from the Claude Science desktop app can also be shared there, because they come over as plugins.